**The three skill categories in Anthropic's skills guide**

"The Complete Guide to Building Skills for Claude" reports that Anthropic has observed three common use cases for skills, the folders of instructions built around a SKILL.md file. Category 1 is document & asset creation, Category 2 is workflow automation, and Category 3 is MCP enhancement. The guide illustrates each with a real skill: frontend-design for the first, skill-creator for the second, and Sentry's sentry-code-review for the third.